**The three steps of staging files**

Staging supplies a Claude Managed Agents (beta) self-hosted sandbox with the files that one session needs, since Anthropic doesn't mount them. It has three steps:

1. Put references to the files in the session's `metadata` field.
2. In the spawn script (the script that the `ant` CLI calls to launch a sandbox) or `--on-work` handler, retrieve the session and read its `metadata`.
3. Stage the referenced files into the working directory before any tool runs.